When does the clock start on the encrypted prompts, responses, and model reasoning held in a customer's bucket? It starts when the customer sends the request to Claude. From that point the data, known as Sealed Safety Data, stays for up to 28 days. This request-based span is the retention period of Enterprise Frontier Safeguards (EFS), an Anthropic feature that is in beta and requires customer-owned storage for Sealed Safety Data.